Writing a first custom skill for Claude doesn't have to begin from an empty skill.md, the core file that holds a skill's metadata and instructions. An existing example can serve as a template to adapt to your own workflow. Anthropic keeps such examples in its GitHub repository, in the skills folder at https://github.com/anthropics/skills/tree/main/skills. Any skill you download should be reviewed before it is enabled.